# Troubleshooting: `claude plugin validate` rejects a Claude Code mod

`claude plugin validate` checks the manifest of a Claude Code mod (a plugin with a JavaScript or TypeScript hooks module) and statically analyzes the module without running it. The entries below cover three failures. In them, `$` means the mods API object that hooks receive.

**The output says `a name bound to a function expression, outside the hook's own file`.**
A hook passes `$` to an arrow function imported from another of the mod's files. An imported function may receive `$` only when its own file declares it with the `function` keyword, as in `export function loadNotes($) { ... }`. Rewrite the declaration, then run `claude --version` in your shell: this cross-file pattern needs Claude Code v2.1.299 or later.

**Validation fails after `$` was handed to a method or a nested function.**
Neither a method nor a function defined inside the hook is a permitted recipient. These are the functions that can take `$` from a hook:

* a function declared at the top level of the file that holds the hook
* the `read` and `update` functions that `$.state` uses
* a function imported from another of your files and declared there with `function` (v2.1.299 or later)

The fix for a nested helper is to lift it out of the hook and declare it at the top level of the same file.

**The hooks code is fine, but the mod still fails validation.**
Look at `name` in the manifest. Some names are reserved for Anthropic's own plugins, including those that begin with `claude-`, so a mod called `claude-tally` fails. Pick an unreserved name and rerun the command on the mod's directory before you share the mod with anyone.